**Well-formed settings that still get rejected**

A property listings assistant is being rolled out to a new region. Its site list is correctly formatted, yet creating the agent fails. Claude Managed Agents (beta header `managed-agents-2026-04-01`) also rejects three web tool values that depend on the search and fetch providers:

- A domain in `allowed_domains`, the hosts a tool may reach, that Anthropic's crawler is not allowed to access.
- A `user_location.country` that the search provider does not support. That message ends in `user_location.country: not a country the search provider supports`.
- A `user_location.timezone` that is not a valid IANA time zone name. `America/Los_Angeles` is a valid example.

`user_location` is the `web_search` setting that localizes results. These checks run on agent create and update, and on session create or update requests that supply `tools`.